Two days into a project, Hana still hasn't run anything. She is building a quiz generator for a language school with Claude on Google Cloud's Vertex AI, and she keeps polishing her first draft of instructions, hoping to get it right before the first test.

In the prompt engineering cycle taught in Claude Academy's course Claude with Google Cloud's Vertex AI, the initial prompt has a humbler job. It should be simple, even when its author knows it isn't great and expects poor results. Its purpose is to provide a clear baseline, the starting measurement that later versions improve on. Hana can write a one-line request for a quiz, list the inputs below it, and run that through her evaluation. The polishing comes afterward, when she applies techniques and re-evaluates.